**`nested: bypass` in a Claude Approvals organization policy**

`bypass` is a value of the `nested` key on a Claude Approvals organization rule, a rule in the config repository's `.claude/approvals.yml`. It takes effect when that rule has a `verdict`, the key stating which approvals a change needs, and applies to a file. For that file, the rule bypasses the repository's own rules, even those that are stricter and those marked `inherit`. Organization rules set to `overwrite`, the default, are bypassed too.